**Am I right that a validation timeout on an external key in the Claude API is worth retrying after a short pause?**

Yes. The Claude API's External Keys error `external_key_validation_timed_out`, returned with HTTP status 400, means that Anthropic's validation of the External Key did not finish in time, so the request was refused. The documented response is to wait a moment and then send the request again. Check the `error_code` before retrying, because `external_key_validation_failed` also uses HTTP 400 and means something else: the External Key failed Anthropic's validation, and the error message gives the reason if there is one.